**When a self-hosted environment ID in a repository has no effect**

A file committed to a repository shouldn't be able to send your cloud sessions to a self-hosted environment that you never selected. For that reason, Claude Code disregards a `ccpool_` ID found in `.claude/settings.json` or `.claude/settings.local.json`, and the `/remote-env` command shows you the value that was ignored. To make a self-hosted environment the default, supply its ID through user settings, managed settings, or the `--settings` flag, under the key `remote.defaultEnvironmentId`.